# How to give a Claude Tag channel broader web access

Use this procedure when a Slack workspace or channel where Claude Tag works needs more of the web than its environment allows. The environment is the sandboxed compute configuration that the channel's sessions run in.

**Check first.** If Claude runs with channel-only access in that place, as it does in a Slack Connect channel, an environment set on the scope doesn't apply, and these steps won't take effect there.

1. **Create a new organization-shared environment.** Editing the current environment would change network access for every channel that runs on it, while a separate environment can be set on just the places that need it.
2. **Pick the network access level.** For work that may reach any domain, select **Full**; afterward the environment list shows it as **Full access**. For work that needs a known set of sites, list those hosts in the new environment's network access setting.
3. **Carry over what the work depends on.** Each session runs on exactly one environment, so the new one replaces the old one rather than adding to it. Copy whatever is still needed from the current environment, such as the setup script and the environment variables.
4. **Assign it.** Open the page for the workspace or channel in the Claude Tag admin settings and set the new environment under **Advanced > Sessions > Environment**.
5. **Test in a fresh thread.** Environment changes reach new threads, so start one before asking Claude to try the host again.

If sessions reach the web but lack a variable or the results of the setup script, return to step 3 and compare the two environments.